**Why a Windows file-access update appears to do nothing**

Because the ACL grant on Windows is session-wide, file access set at startup remains in force for a sandboxed command even when a later config update asks for something different. The parts affected are `filesystem.*` and `credentials.files`, which together form the file-access set; the other parts of the update are applied as usual. The mismatch is reported only when `SRT_DEBUG` is on. This is how the Anthropic Sandbox Runtime (`srt`) handles such lines on its `--control-fd` channel.